**Choosing where to ask for a cross-channel post**

If you want Claude to reply or react in a different Slack channel, make the request from a public channel, the only starting point that permits posting, replying, and reacting. Requests made in a private channel or a group DM cannot write elsewhere at all. A one-to-one DM sits in between: Claude can create new top-level messages, and every one waits for you to select **Approve and post**. The destination has to be a public channel with Claude as a member. These rules govern how Claude Tag acts in other channels.